**Manual mode and provider review in Claude Desktop on 3P with Microsoft Foundry**

Manual mode in the Claude tab includes a review by the inference provider, starting with Claude Desktop 19.39161.1. A Manual mode session asks the provider to review Claude's shell commands and the sub-agents that Claude starts. The request is made even where `autoModeEnabled`, the key behind the **Allow Auto mode** setting, is `false`. Runs of a scheduled task are covered, and so is a chat where advanced file analysis is on. Claude Desktop has no setting that turns this review off.